Every pull request on a contract-template editor triggers a script that creates a fresh, separate area on Claude Platform for a preview build. Nothing ever cleans these up, and one morning the script fails with a `400` error:

```
Workspace limit reached
```

The areas are workspaces, and a Claude Platform organization can hold at most 1,000 of them by default. An attempt to create another at that limit returns this error. Archived workspaces are excluded from the count, and so is the default workspace that every organization has.

Since archived workspaces don't count, archiving those left over from merged pull requests makes room for new ones. The cleanup should skip the Claude Code workspace, because archiving it disables Claude Code sign-in through Console billing for the whole organization. A team that needs more than 1,000 workspaces contacts its account team.